A university IT group wants one pipeline to push updated files to three plugins. The course-planning plugin updates, the second returns `403`, and the third returns `400`. Ownership and marketplace type can explain the difference.

In the Claude Enterprise Plugins API, `POST /v1/organizations/plugins/{plugin_id}/versions` adds a version, an immutable snapshot of one upload, and returns it. The request needs an Enterprise Admin API key with the `write:plugins` scope. It works only on an organization-owned plugin in a `manual` marketplace.

A member-owned plugin returns `403`, so the pipeline should drop the plugin that a staff member built as their own. A plugin in a marketplace synchronized from Git returns `400`, and the way to update it is to change the repository. A `400` can also mean that the uploaded name differs from the plugin's or that the upload breaks the upload requirements.